**Reviewing a credential's token refresh settings**

A developer who wants to confirm which OAuth client and token endpoint a vault credential uses for renewal can read them from the Claude API's response, though the refresh token submitted at creation is left out. The client appears as `client_id`, the URL as `token_endpoint`, and the way the client authenticates as `token_endpoint_auth`, with `resource` and `scope` as optional extras. These fields make up `auth.refresh`, typed `BetaManagedAgentsMCPOAuthRefreshResponse`. It is an optional, nullable part of `mcp_oauth` credentials in the Managed Agents beta, used when token refresh is supported.